**Where does my API key go when I list RBAC Groups with curl?**

*I have my key in an environment variable called `ANTHROPIC_API_KEY` and want a quick terminal command to see our groups. Could someone show me a complete request?*

Put the key in the `Authorization` header as a Bearer token, as the Claude API reference example for List RBAC Groups does:

```bash
curl https://api.anthropic.com/v1/organizations/rbac_groups \
    -H 'anthropic-version: 2026-10-21' \
    -H "Authorization: Bearer $ANTHROPIC_API_KEY"
```

Keep the double quotes around the `Authorization` header so that the shell substitutes your key. The command makes a `GET` request to `/v1/organizations/rbac_groups` and returns RBAC Groups from the Claude Enterprise tenant. This is a beta endpoint, and the RBAC Groups API is offered to Claude Enterprise organizations only.